On her second week as a Canvas administrator, Elena is handed the job of connecting Canvas LMS to the university's Claude for Education plan. She has a list of URLs to enter but cannot find the form that takes them.

The form belongs to a Developer Key, which is the first thing to create when setting up the Claude LTI, the LTI 1.3 integration between Claude for Education and Canvas. Elena signs in to Canvas as an administrator and navigates to **Admin -> Developer Keys**. There she clicks "+ Developer Key" and then "+ LTI Key." That second click leads to the fields for the key name, description, redirect URIs, title, target link URI, OpenID Connect initiation URL and JWK method.